**Our associates are swamped with new data-room uploads. If the diligence-grid agent's watch mode tags something "low priority", we can just skip it, right?**

No. Watch mode is one of two modes in the `diligence-grid` managed-agent template from anthropics/claude-for-legal, and each steering event selects which one runs. In watch mode the agent monitors the virtual data room for uploads since a cutoff, classifies each against your team's diligence request-list categories, and flags those in high-priority categories: Material Contracts, Litigation and IP. The classification uses metadata and previews, not full documents. For that reason the template's README says to treat the watch report "as a queue, not a filter", because an upload tagged "low priority" can still be the side letter that changes the deal.